The skill-creator skill, published in Anthropic's claude-plugins-official repository, calls the step of improving a skill from user feedback "the heart of the loop". The loop is the cycle of drafting a skill, running test cases, having the user review the results and revising. For the revision step, skill-creator gives Claude four principles: generalize from the feedback, keep the prompt lean, explain the why, and look for repeated work across test cases.